**Archived workspaces showing up in a telemetry destination's list**

*Hi, I'm fairly new to the organization endpoints of the Claude API. We archived a couple of workspaces, and I thought they would disappear from the results when I list a telemetry destination's workspaces. They're still there. Did I call it wrong?*

Your call is fine. The list returned by `GET /v1/organizations/telemetry_destinations/{destination_id}/workspaces` (List Telemetry Destination Workspaces) includes archived workspaces. Finding a `workspace_id` in the response tells you that the workspace is on the destination's workspace list, and that workspace may be archived. If you count the entries in `data`, archived workspaces on the list are part of that count.